The task pane UI, analytics, and telemetry of the Claude for M365 add-in are all served by one host, whether the organization uses the Anthropic API with Claude accounts (1P) or a third-party platform with Microsoft Entra ID (3P). On 1P, that same host takes on three more jobs: relaying dictation audio over WebSocket, skill downloads, and icon search through Microsoft's icon service. The host is `pivot.claude.ai`, and both network allowlists mark it as always required.